Ruby already has a method called `Kernel#system`, and a parameter with the same name would shadow it. For that reason, a developer sending a system prompt to the Claude API through the Anthropic Ruby SDK writes the keyword with a trailing underscore: `system_:`. Give it an array of text blocks on `client.messages.create`. Ordinary hashes are enough for each block, because the `OrHash` type alias permits them.

```ruby
client.messages.create(
  model: :"claude-opus-5-6",
  max_tokens: 16000,
  system_: [{ type: "text", text: "Answer briefly." }],
  messages: [{ role: "user", content: "What is the capital of France?" }]
)
```